**Lab exercise: one citation per assembly step (Claude API, Python SDK)**

*Goal.* Send furniture instructions to `claude-opus-5-6` so that citations point to whole steps.

*Setup.* Use a custom content document. This is a `document` block whose `source` has `type` set to `content`, with a `content` field that lists content blocks. Place it in the user message next to a text block that holds the question.

```python
client = anthropic.Anthropic()

response = client.messages.create(
    model="claude-opus-5-6",
    max_tokens=1024,
    messages=[
        {
            "role": "user",
            "content": [
                {
                    "type": "document",
                    "source": {
                        "type": "content",
                        "content": [
                            {"type": "text", "text": "Step 1. Attach the legs. Use the long screws."},
                            {"type": "text", "text": "Step 2. Fit the shelf."},
                        ],
                    },
                    "title": "Table assembly",
                    "context": "Printed leaflet, not cited from",
                    "citations": {"enabled": True},
                },
                {"type": "text", "text": "Which screws do the legs need?"},
            ],
        }
    ],
)
print(response)
```

*Task 1: count the chunks.* A chunk is the smallest unit that Claude can cite. The first block holds several sentences, yet the document has only two chunks, because the API does not subdivide the blocks of a custom content document.

*Task 2: name the citation fields.* A citation into this document has the type `content_block_location`. It carries `cited_text`, `document_index`, `document_title`, `start_block_index` and `end_block_index`. The text in `cited_text` adds nothing to the output token count.

*Task 3: predict the indices.* Suppose that only step 1 is cited. Counting of blocks begins at zero, so `start_block_index` is 0. The end value is exclusive, meaning that it names the first block outside the citation, so `end_block_index` is 1.

*Extension.* Split step 1 into two blocks. The screw instruction then becomes block 1 and can be cited without the rest of the step.